A holding phrase is a short spoken line that a voice product built on the Claude API plays when a tool call starts. Its on-screen counterpart is a status line that names the tool currently in use. Both come from the application and not from the model, and both fill the gap that a user would otherwise spend in silence during thinking or tool calls. They address the same gap as the `display` field on the thinking configuration.